The Datadog connector for Claude includes three metric tools and one monitor tool in its list of 24. The metric tools are `get_datadog_metric`, `search_datadog_metrics` and `get_datadog_metric_context`. The single monitor tool is `search_datadog_monitors`. The connector's Claude marketplace listing presents it as a way to debug and resolve issues using Datadog telemetry.